**Breaking `acme-labs/*` into named repos only narrows access, so it shouldn't count as adding anything. Correct?**

It does count as adding. In a Claude Tag Bundle, an `owner/*` entry such as `acme-labs/*` covers every repository that Claude's GitHub App reaches in that organization. To remove one covered repository, or to make it read-only, you replace the `owner/*` entry with the repositories that you want to keep. The Claude Tag API (beta, Claude Enterprise organizations only) treats that replacement as adding those repositories, and organizations with restricted changes can't add repositories.

There's a second effect. The `owner/*` entry also covered repositories that the GitHub App reaches later, and a list of named repositories doesn't cover them.